**Checking what a form submission logged and requested**

To isolate the effects of one action in Claude's browser use tool, read the tab's diagnostics, perform the action, then read again: the second result contains only entries newer than the first. Each entry takes a single line. Log, warning and error output comes from `read_console`; request details (method, URL, status, MIME type, timing) come from `read_network`. In `browser_toolset_20260801` these two members are disabled by default, so they have to be enabled before Claude receives them.